**Code review: an `mcp_oauth` credential for Claude Managed Agents (Python SDK, beta)**

The change adds a Slack credential to an existing vault, the per-user collection of third-party credentials in Claude Managed Agents.

```python
credential = client.beta.vaults.credentials.create(
    vault_id=vault.id,
    display_name="Alice's Slack",
    auth={
        "type": "mcp_oauth",
        "mcp_server_url": "https://mcp.slack.com/mcp",
        "access_token": "xoxp-...",
        "expires_at": "2099-12-31T23:59:59Z",
        "refresh": {
            "token_endpoint": "https://slack.com/api/oauth.v2.user.access",
            "client_id": "1234567890.0987654321",
            "scope": "channels:read chat:write",
            "refresh_token": "xoxe-1-...",
            "token_endpoint_auth": {
                "type": "client_secret_post",
                "client_secret": "abc123...",
            },
        },
    },
)
```

**On `type`.** Vaults accept MCP credentials (`mcp_oauth`, `static_bearer`, `wag`) and environment variables (`environment_variable`). For an MCP server that uses OAuth 2.0 with a user's tokens, `mcp_oauth` is the right pick.

**On `mcp_server_url`.** This URL is the credential's key. At session runtime, a connection from the agent to a server at this address gets the token injected automatically. Please compare it with the URL that the agent connects to.

**On `refresh`.** Keep this block. Supplying it is what makes Anthropic renew the access token at expiry.

**On `token_endpoint`.** Verify this line before merging, because it can't be edited after the credential is created. It has to be the token endpoint of the same OAuth flow that produced the refresh token, since all refresh requests from Anthropic go to it.

**On `token_endpoint_auth.type`.** The value `client_secret_post` places the client secret in the POST body. If the refresh call should use HTTP Basic authentication with the secret, the value is `client_secret_basic`. For a public client, it is `none`.